# Troubleshooting: Claude Desktop or claude.ai misbehaves behind a corporate proxy

Blocking different hosts breaks different parts of Claude Desktop and claude.ai, so the symptom suggests which rule to inspect.

**The app does not load, although `claude.ai` is allowed.** Check the Anthropic CDN hosts. They include `assets-proxy.anthropic.com` and the `*.claudeusercontent.com` origins, the latter being where artifacts in these apps are served from. With `claude.ai` open and the CDN hosts closed, Claude Desktop and claude.ai can fail to load. Allow both entries.

**Everything works except an interactive tool result.** Some tool results appear as widgets in the conversation, such as the MCP Apps that certain connectors supply. When `*.claudemcpcontent.com` is blocked, those widgets never load while the rest of the app carries on working. Allow that wildcard entry to restore them.

**An artifact shows the wrong typeface.** An artifact that takes its typeface from Google Fonts makes requests to `fonts.googleapis.com` and `fonts.gstatic.com`. Neither host is required. With them blocked, the artifact still renders, using fallback typefaces. Allow the two hosts if the intended font matters, or leave them blocked and accept the substitute.

**Part of an artifact does nothing, for example a chart is missing.** The artifact may depend on a JavaScript library from a blocked host. The library hosts are `cdnjs.cloudflare.com`, `cdn.jsdelivr.net`, `cdn.tailwindcss.com`, `code.jquery.com`, `unpkg.com` and `cdn.plot.ly`. Whatever in the artifact relies on a blocked library stops working, and nothing substitutes for it the way a fallback typeface substitutes for a font. The fix for those parts is to unblock the library host.